**We have no eval and no way to score outputs. Can I just eyeball a few answers and approve Claude API cost changes that way?**

Only for free wins, the changes like prompt caching that cut cost without lowering quality. Measure those on cost alone and gate them with a manual before/after look at a handful of real answers. That spot-check never clears a tradeoff such as lower effort or a different model; those stay unapplied proposals. You can still learn something from a cost-only effort sweep: run the same matrix of tasks and effort settings, drop the pass-rate column, and lay out each task's outputs at every setting side by side so a person can judge quality. State that the run was cost-only, and don't invent a grader.